**Q: I've been digging around Zoom Marketplace for ages looking for the host/attendee role value for my macOS Meeting SDK app. It's in App Credentials with the key and secret, isn't it?**

It isn't there. According to the macOS Meeting SDK reference in the Zoom plugin for Claude (in Anthropic's knowledge-work-plugins repository), the value of `ZOOM_ROLE` comes from your app's business logic, while App Credentials is where the SDK key and secret are found.

`ZOOM_ROLE` is required, and it sets the signature role: `0` means attendee and `1` means host. Setting the host role in a shell looks like this:

```bash
export ZOOM_ROLE="1"
```

For an attendee, the value would be `0`.